**`replayed` on `content_block_delta`**

`replayed` is an optional boolean on the `content_block_delta` stream event of the beta Claude Messages API (`POST /v1/messages`). It is `true` when the response that returned the token already showed this output. The field sits at the top level of the event, next to `type`, `delta` and `index`, and an event may omit it.

```json
{"type": "content_block_delta", "index": 0, "delta": {"type": "text_delta", "text": "Hello"}, "replayed": true}
```